**Getting the final answer from a Claude Agent SDK run**

To send one prompt and read the agent's conclusion in Python, collect every message of the response and look at the last one. The Claude Cookbook's observability agent notebook, published September 12, 2025, does this in three moves: open the client as an async context manager, await the query, then iterate asynchronously over the response. In the code, `options` is a `ClaudeAgentOptions` object and `prompt` is a string. The answer is at `messages[-1].result`.

```python
from IPython.display import Markdown, display

messages = []
async with ClaudeSDKClient(options=options) as agent:
    await agent.query(prompt)
    async for msg in agent.receive_response():
        messages.append(msg)

display(Markdown(f"\nResult:\n{messages[-1].result}"))
```